**Serving both human reviewers and pipelines from one agent**

Reviewers do better with a prose briefing, while automated systems do better with JSON, and an agent built on the Claude Agent SDK doesn't have to serve only one of them. Anthropic's agent-sdk-workshop reports that supporting both is common among production agents. One approach has a second, dedicated agent take the written briefing and convert it to the structured shape, which the workshop calls an "export" sub-agent. The other approach gives the agent a `--format json` flag.